**Telling the agent what its notebook is for**

Nadia manages maintenance for a chain of apartment buildings. Her triage agent has a shared place for notes, and she wants it to check past repairs there and log new ones in one fixed format. So far she has repeated those rules in the opening message.

The rules belong in the optional `instructions` field of the `memory_store` resource, the entry that attaches a memory store to the sessions of a Managed Agents deployment. The field gives per-attachment guidance on how to use that particular store. It holds up to 4096 characters, and the text is rendered into the memory section of the system prompt. She sets it in the Claude API's beta `POST /v1/deployments` request:

```json
"resources": [
  {
    "type": "memory_store",
    "memory_store_id": "memstore_repairs01",
    "instructions": "Check past repairs first. Log new ones as building, unit, issue."
  }
]
```

Access defaults to `read_write`, which suits logging.